Claude Code is used heavily across engineering at Atlassian, the maker of Jira and Confluence, according to Anthropic's case study on the company. A pilot, described in the case study as recent, extended Claude Code to non-technical teams. In that pilot, product managers and designers used it to prototype, commit small code changes and build custom internal apps.